Real features reaching real customers is how Anthropic characterizes what AI coding agents achieved in 2025. During that year, Anthropic says, the agents stopped being experimental tools and became production systems. This retrospective claim appears in "From assistance to collaboration," the foreword to Anthropic's 2026 Agentic Coding Trends Report.